**Worked example: summarizing session duration**

The statistical-analysis skill, part of Anthropic's Data Analyst plugin, includes a model sentence for reporting session length:

"The median session duration is 4.2 minutes, but the top 10% of users spend over 22 minutes per session, pulling the mean up to 7.8 minutes."

Taking the sentence apart shows several of the skill's instructions at work.

**Two centers, not one.** The sentence gives a median of 4.2 minutes and a mean of 7.8 minutes. The skill tells Claude to always pair these two for business metrics, because a significant divergence signals skewed data, where the mean alone is misleading.

**Percentiles explain the gap.** The 4.2 figure is p50, which the skill reads as the typical user. The group above 22 minutes is the top 10%, which it associates with p90 and power users. Key percentiles tell a richer story than the mean alone, and the skill's full list is:

```
p1:   Bottom 1% (floor / minimum typical value)
p5:   Low end of normal range
p25:  First quartile
p50:  Median (typical user)
p75:  Third quartile
p90:  Top 10% / power users
p95:  High end of normal range
p99:  Top 1% / extreme users
```

**What a complete description adds.** Claude is asked to characterize every numeric distribution on five points, and the sentence covers center: mean, median and their gap. The other four are shape (normal, right-skewed, left-skewed, bimodal, uniform or heavy-tailed), spread (standard deviation or IQR, the distance from p25 to p75), outliers (their number and how extreme they are), and bounds (a natural floor like zero or a ceiling like 100%).